Looking at trial data more than once affects the statistics, so confidence intervals and p-values get adjusted for the multiple looks, and estimates are corrected for early stopping bias where that applies. An early stop has to be reported along with why it happened, what the results were and which analyses were run. To plan the looks in advance, the clinical-trial-protocol skill in Anthropic's anthropics/healthcare repository supplies an Interim Analysis Plan table in Section 9.4.6, listing timing, information fraction, efficacy boundary, futility boundary and alpha spent for each one.